**Refused turns in Managed Agents**

When a turn is refused in Managed Agents on Claude Platform, the developer deals with that refusal as a separate matter. The feature that retries a declined request on a second model inside one API call isn't available in that product. That feature is server-side fallback, a beta, and the Messages API is the only place where it can be used.